**Q: If the Claude Tag API returns `"action": {"type": "block"}` on an entry, it's a plain block rule, correct?**

Not always. When that domain entry also has `read_only: true`, it might be an entry that requires approval. The Claude Tag API (in beta, for Claude Enterprise organizations only) presents an approval-required entry as a block entry, and the entry refuses matching requests the way a block entry does. An approval requirement is a setting that the API can't set, which is why these entries are read-only. Nothing in the response separates them from other read-only block entries, because no field marks the approval requirement. From API data alone, the accurate description of a read-only block entry is that it refuses requests and may or may not require approval.